A Terraform configuration for the Claude API sometimes has to handle organization resources, such as `anthropic_workspace`, alongside Managed Agents resources that live in an existing workspace. Each provider block should hold no more access than its resources require, so the Anthropic Terraform provider handles this case with a pair of blocks. Managed Agents resources run through an unaliased default block backed by a workspace login, while organization resources run through an aliased `provider "anthropic"` block that names an organization-level profile.